`prefix_binding_mismatch` entries mark requests in which earlier parts of a conversation were edited before thinking blocks were sent back. If your code assembles the `messages` array itself, test it for such edits against `claude-mythos-5-2` and fix every entry that appears. On Claude Mythos 5.2, a request that fails this prefix check receives a 400 error. Keep the conversation history append-only from then on, meaning new turns are added and old ones stay untouched. That practice also keeps the prompt cache warm.